The `mcp_tool_result` block holds the output of a Model Context Protocol (MCP) tool in a Messages API response from the beta MCP connector. Under `mcp-client-2026-11-21`, each image in its `content` is a base64 `image` block, and `text` blocks can appear beside it. Locate the result block by its `type`, since `mcp_tool_listing` blocks, which record servers' tool lists, can come first in the response.

```json
{
  "type": "mcp_tool_result",
  "tool_use_id": "mcptoolu_014Q35RayjACSWkSj4X2yov1",
  "is_error": false,
  "content": [
    { "type": "text", "text": "Revenue by quarter" },
    {
      "type": "image",
      "source": {
        "type": "base64",
        "media_type": "image/png",
        "data": "iVBORw0KGgoAAAANSUhEUgAA..."
      }
    }
  ]
}
```